**Q: I thought reading files never needed approval in Claude Code. Why did it ask before opening a file in another folder?**

Reading can prompt you under one condition. Claude Code reads the contents of files with the built-in `Read` tool, and in Manual mode that tool asks before reading most files outside your working directories. If you were in Manual mode and the file sat outside those directories, the prompt you saw is the expected behavior. The rule covers most outside files, not all of them. To control when Claude asks first, configure permission rules in your settings, where `Read` is the exact string that identifies this tool.